Claude Opus 4.8 can differ in token usage and behavior depending on the kind of coding agent it powers. In an interactive, synchronous agent, where the user takes several turns, the model tends to consume more tokens than in an autonomous, asynchronous agent that receives a single user turn. The primary cause is that Claude Opus 4.8 reasons more after user turns. This added reasoning can improve long-horizon coherence, instruction following, and coding capability over a long interactive session, and higher token usage is the price.